A paralegal at a small real estate firm installs a legal plugin expecting a ready-made workflow for her practice area, and the first thing she sees is a short note explaining that she may be in the wrong place. She has opened the cold-start-interview skill of the `legal-builder-hub` plugin, part of Anthropic's anthropics/claude-for-legal repository. The skill has Claude begin with a brief preamble stating that `legal-builder-hub` is for finding, installing and managing community-contributed legal skills.

The preamble sends her in one of two directions. Someone who wants a practice-area workflow should install one of the `legal-*` plugins directly. Someone who wants to see what is available can run:

```
/legal-builder-hub:registry-browser
```

The same preamble then asks whether she wants the quick setup or the full one.